**Directory listings run serially in my agent. Is there prompt wording aimed at that?**

Chatty question, sorry! My Claude API agent does `ls` here, waits, `ls` there, waits. Same with opening files.

**Answer:** There is. The stronger system prompt for parallel tool use on Claude 4 and later models, the block in `<use_parallel_tool_calls>` tags, covers both of your cases in its middle sentences:

```text
For example, when reading 3 files, run 3 tool calls in parallel to read all 3 files into context at the same time. When running multiple read-only commands like `ls` or `list_dir`, always run all of the commands in parallel.
```

These examples illustrate the block's general rule, which is to invoke tools simultaneously for independent operations. The block is recommended when the default isn't sufficient.